**Decision guide: can you select a traffic routing location for Claude?**

A traffic routing location is the place to which Anthropic sends a customer's traffic. Work through the questions below to see which statement applies to your account.

**1. Is the account on Claude Free, Pro or Max?** These are consumer products. Anthropic's statements on server location for commercial products do not describe them, and that remains so when such an account uses Claude Code. Read the separate Privacy Center article for consumer products instead.

**2. Do you use the Claude Developer Platform?** Users of the Claude Developer Platform can select their traffic routing location.

**3. Are you on the Enterprise Plan?** Check the billing model. Enterprise Plan users on usage-based billing can select their traffic routing location. The option is stated for usage-based billing specifically.

**4. Have you given no instructions and made no other agreement?** Then the default for commercial products, such as Claude Enterprise and the Anthropic API, is in effect: Anthropic may route customer traffic to select countries in the US, Europe, Asia and Australia.

| Account | Routing statement |
|---|---|
| Claude Developer Platform | Location can be selected |
| Enterprise Plan, usage-based billing | Location can be selected |
| Commercial product, no agreement or instruction | Select countries in the US, Europe, Asia and Australia |
| Free, Pro, Max (including Claude Code on those plans) | Covered by a separate article |

Two cautions accompany both selection options. Anthropic notes that data is stored in the US. It may also process data for internal processes in countries where it or its affiliates operate.